**Passing work from one agent to the modeling agent**

An integration engineer runs one agent that reviews earnings and another that assembles pitch decks. She wants to understand how a request from either would reach the agent that builds financial models.

In Anthropic's anthropics/financial-services repository, `scripts/orchestrate.py` does the routing. When the Model Builder managed agent is invoked from `earnings-reviewer` or `pitch-agent`, the calling agent's `handoff_request` is routed to Model Builder by that script.

The two callers are other managed-agent templates in the same repository. The `earnings-reviewer` agent goes from an earnings call and filings to a model update and a note draft, while `pitch-agent` turns comps, precedents and an LBO into a branded pitch deck. If a handoff to Model Builder needs tracing, the routing step to read is `scripts/orchestrate.py`.